**Resuming on a fresh runner**

Resuming a Claude Code self-hosted session on a fresh runner discards the work the session hadn't pushed. The new runner clones the repository again from its starting branch, so anything left unpushed on the earlier runner isn't in that clone. A runner is the process, deployed inside your own network, that executes cloud sessions for a self-hosted environment. This is a known limitation in the public beta, which is available on Team and Enterprise plans.